**Q: Quick check: Saypage's caption skill for Claude tops out at five hashtags, yes?**

Yes. The `instagram-caption` skill in the Saypage plugin uses up to five hashtags, according to its description in the Claude marketplace. The skill writes an Instagram caption that works before the "… more" cut. Besides the hashtags, the caption has a first line, a body, one call to action and search words. Often the caption includes a "Comment KEYWORD" ask, which invites followers to comment a chosen word and is tied to a Saypage DM (direct message) automation.